`MNS150MI_GetUserData_CurrentUser` is the call that the Claude for Manufacturing `onboarding` skill uses to test an Infor M3 connector. Claude is to read back the company, division, facility and warehouse that the call returns. At the same point in the Systems step, the skill has Claude state once which data the plugin cannot get from M3, namely standard cost and quote history.